Before relying on a list of clauses pulled out by software, a general counsel asks how closely anyone checked it and whether the check went well. The summary written by the ai-tool-handoff skill, in the corporate-legal plugin of Anthropic's claude-for-legal repository, answers in its QA section:

```markdown
### QA

**Trust level:** [per `~/.claude/plugins/config/claude-for-legal/corporate-legal/CLAUDE.md`]
**Sample size:** [N] docs spot-checked
**Error rate:** [X]% — [Accepted / Widened sample / Full re-review triggered]
```

The trust level, meaning how much checking Luminance or Kira output receives (use as-is, spot-check, or full re-review), comes from the practice profile at that path. The sample size is the number of documents spot-checked. The error rate carries one of three outcomes: Accepted, Widened sample, or Full re-review triggered. Under spot-checking, a low error rate means the batch is accepted, and errors mean the sample is widened.